To avoid deprecated endpoints when working with account settings or conversations in Zoom Revenue Accelerator, a developer uses paths that begin with `/zra/`. According to the endpoint inventory in the partner-built Zoom plugin for Claude, each operation in the Accounts and Conversations tags appears twice, once in a non-deprecated form and once in a deprecated form. For example, `/zra/conversations` stands in place of `/iq/conversations`. In both tags, the deprecated forms are those under the `/iq/` prefix.